**House conventions for Claude calls in our PHP codebase**

New team members should follow these four rules when using the Anthropic PHP SDK.

**Write requests as arrays with camelCase keys.** Array-shape syntax is the idiomatic style for this SDK. Spell keys as `cacheControl` on a system text block and `budgetTokens` inside `thinking:` (the budget belongs only in requests to older models).

**Send long system prompts as text blocks.** The `system:` argument accepts an array of them, and the prompt caching marker sits on the final one.

```php
$message = $client->messages->create(
    model: 'claude-opus-5-6',
    maxTokens: 16000,
    system: [
        ['type' => 'text', 'text' => $longSystemPrompt, 'cacheControl' => ['type' => 'ephemeral']],
    ],
    messages: [['role' => 'user', 'content' => 'Summarize the key points']],
);
```

**Check a block's kind before reading it.** Claude Opus 5.6 always thinks, and thinking blocks precede the text block in `$message->content`. Loop over the content instead of indexing into it:

```php
use Anthropic\Messages\ThinkingBlock;

foreach ($message->content as $block) {
    if ($block instanceof ThinkingBlock) {
        echo $block->thinking;
    } elseif ($block->type === 'text') {
        echo $block->text;
    }
}
```

The test `$block->type === 'thinking'` identifies the same blocks. We prefer `instanceof` because it narrows the type for PHPStan, our static analyzer. The request above prints no reasoning on Opus 5.6 until `thinking: ['type' => 'adaptive', 'display' => 'summarized']` is added.

**Store signatures untouched.** Every `ThinkingBlock` carries `$block->signature`, an opaque string. Any code that returns thinking blocks to Claude in later turns of a conversation has to send that string exactly as it arrived, so our history layer never parses, shortens or normalizes it.